Two handoffs are unassigned in a project tracker for a car-wash franchise tool: who at the software company registers the product, and who at each franchisee says yes to paying for its own Claude usage. The project lead has put "anyone technical" in both cells.

Neither cell is right. This is Linked billing, a Claude Platform OAuth feature, and each side has its own role requirement. At the software company, an Admin of its Claude organization creates the OAuth app, the product's registration with Anthropic, in the Claude Console. At the franchisee, the approver must hold the Admin role or the Billing role in the franchisee's Claude organization. A site manager with neither role can't approve the app, however often he uses the tool. The lead should also note that Claude Platform OAuth is in beta and might not be suitable for production use.